**Q: Porting a refusal fallback list from Python to TypeScript, Ruby and Go. The Python entry has `"speed": None`. What's the matching syntax elsewhere?**

A: Python's `None` sends a `null` speed on the fallback entry, and each Claude SDK has its own form for it:

| SDK | Entry with a `null` speed |
| --- | --- |
| Python | `{"model": model, "speed": None}` |
| TypeScript | `{ model, speed: null }` |
| Ruby | `{model: model, speed: nil}` |
| Go | `ExtraFields: map[string]any{"speed": nil}` |

Go is the one to watch, since the null travels through `ExtraFields`. Keep the explicit null while porting, because dropping the field can change behavior. In client-side fallback, `null` removes `speed` from the retry. In server-side fallback, `null` means standard speed with the `server-side-fallback-2026-07-01` beta and counts as not set with `server-side-fallback-2026-06-01`.